**`fallback-credit-2026-07-01` as the default of the middleware's `betas`**

`betas` is an option of the beta client-side refusal fallback middleware in the Python, TypeScript, C#, Java and Ruby Claude SDKs. Whatever it holds is added to each request that the middleware handles, and left alone it holds `fallback-credit-2026-07-01`. Setting it to an empty list sends no betas, after which refusals arrive without a credit token. Go and PHP are different: those SDKs send `fallback-credit-2026-07-01` in every case.